Before an incident ever happens, an engineer at a language-tutoring app wants a cheat sheet that says which Kubernetes object holds which key for the company's private link to Claude. A Helm install of an MCP tunnel in Claude Enterprise keeps its credentials in these Secrets, where CA means certificate authority:

| Secret | Contents |
| --- | --- |
| `tunnel-connect` | Connect token |
| `tunnel-setup` | Setup token |
| `tunnel-ca` | Your own CA |
| `tunnel-tls` | Your own server certificate |
| `mcp-tunnel` | CA and server certificate that setup stores |

A cheat sheet can go stale, because a name changes when you replace a connect token or your own CA. During a compromise cleanup, run `kubectl -n mcp-tunnel get secrets` to find the `mcp-tunnel` Secret and each one that you created for a token, a CA, or a certificate.